**Q: Just to confirm my design: for a Zoom Video SDK app on macOS, the SDK secret stays on my server and the backend creates the token, right?**

That matches what the Video SDK macOS 5-Minute Preflight Runbook in the partner-built Zoom plugin for Claude asks for. Its credentials check has three items. The Video SDK app credentials, meaning the SDK Key and Secret, are stored server-side. The session JWT (JSON Web Token) is generated by the backend. The session fields `sessionName`, `userName` and role type are resolved before the app joins.

Your design covers the first two items, so verify the third as well. The same runbook lists a session field mismatch, alongside an invalid or expired token, as a cause of a join that fails immediately.